The `update` method under `client.beta.organization.claude_tag.bundles.domains` in the Anthropic Python SDK can extend a Claude Tag allow entry, a Bundle rule letting Claude's requests reach a host. This call adds `POST` and doesn't touch the hosts:

```python
client = anthropic.Anthropic()

domain = client.beta.organization.claude_tag.bundles.domains.update(
    "apr_01Tk7mWb4XcQ9dF2yLs8Vn3e",
    bundle_id="capp_011CZkZjLP1cWxj5EtMmdgbq",
    match={"methods": ["GET", "HEAD", "OPTIONS", "POST"]},
)

print(domain.match.methods)
```

All four methods are listed because the sent list replaces the stored one. The Claude Tag API is in beta and restricted to Claude Enterprise organizations.